# Briefing: managing workspaces with the Anthropic Terraform provider since version 0.2.0

Version 0.2.0 of the Anthropic Terraform provider, dated 2026-12-15, changed several things for people who manage workspaces.

**Two types, the same workspaces.** `anthropic_workspace` and `anthropic_beta_workspace` manage the same set of workspaces, so pick one of the two types for each workspace. The beta type can attach an `anthropic_beta_external_storage` bucket. Anthropic must first enable External Storage for the organization, and because creating the storage activates it, the bucket and Anthropic's access to it have to be ready beforehand.

**Finding workspaces.** The `anthropic_workspaces` data source can be filtered by `user_profile_ids`, up to 10 IDs, and then returns only workspaces with one of those user profiles attached. The release also began reporting automatic approvals of spend-limit increases and added IAM user and root user caller types for Amazon Bedrock.

**Switching organizations.** Pointing `organization_id` and the credentials at a different organization used to make Terraform drop organization-level resources, workspaces among them, from state and create them anew there. Since 0.2.0, `plan`, `apply` and `destroy` halt with "Resource belongs to another organization" and leave state untouched. To continue, either restore the first organization's credentials and `organization_id`, or run `terraform state rm` and then create or import the resource in the new organization.

**Gaps in that check.** The provider can't perform it in three cases: when `organization_id` is `unchecked`, when the resources are RBAC groups or their members, and when an earlier version created the resource and nothing has updated it since.